A DevOps lead at a bicycle manufacturer is writing a provisioning script for Claude Tag and has reached its last step, which adds a new entry under an existing bundle's `/targets` path. He has been assembling that URL by hand. The Anthropic Python SDK has a beta method for it: `client.beta.organization.claude_tag.bundles.targets.create`. A bundle is the Claude Tag organization resource identified by `bundle_id`, and targets are one of its sub-resources. The method takes `bundle_id` as its first argument, sends POST /v1/organizations/claude_tag/bundles/{bundle_id}/targets, and returns the result as a `BetaClaudeTagBundleTarget`. In this call, `client` is the SDK client and `params` holds the request parameters:

```python
target = client.beta.organization.claude_tag.bundles.targets.create(
    bundle_id, **params
)
```